Is the plugin being used at all, and how much context does it take up? An organization can answer both questions about a plugin (a package of skills, connectors, commands or agents) that it has rolled out to people working in Anthropic's command-line coding tool. Because the plugin was distributed inside the organization to those users, the context cost and usage are measured for the rollout in Claude Code.